**Claude never looks at devtools-type output in my browser agent. Is there a switch, and what's the catch?**

Two members of the browser use tool (`browser_toolset_20260801`), `read_console` and `read_network`, are optional and off by default. Turn them on through `configs`, and only if your executor implements them and the task calls for them:

```json
{
  "type": "browser_toolset_20260801",
  "configs": {
    "read_console": { "enabled": true },
    "read_network": { "enabled": true }
  }
}
```

They let Claude trace a stuck spinner to a failed request, or a dead button to a script error, without a long series of screenshots. The catch is the content. Pages control these entries, and secrets often show up in them, for instance tokens inside request URLs. Before returning anything, redact credential-like values you don't want in Claude's context and truncate very long entries.